**Accepting a changed plugin command in Claude Code**

Users have to accept a plugin's new command after its maintainer edits the `command` or switches the `mode` of a `command` source. The prompt appears when they run `claude plugin update` in a terminal: Claude Code presents the new command and asks for acceptance. To find the exact update command, users open `/plugin` and look at the Errors tab, which lists it beside the new command once their copy of the marketplace has picked up the edit. Maintainers should tell users to take this step.